**Why an idle plugin isn't flagged**

Tomasz, a game tools programmer, hasn't touched one of his Claude Code plugins in two months, yet Claude Code never marks it as stale. He suspects a bug.

The **Not used recently** header on the **Installed** tab of `/plugin` collects enabled marketplace plugins that the user installed and left unused for at least 14 days and 10 sessions. It never appears for these plugins:

* Plugins loaded with `--plugin-dir` or from a skills directory
* Plugins enabled through managed settings, or mounted from a seed directory
* Plugins the user marked as favorites
* Plugins that include a theme, output style, monitor, or workflow

The last group is exempt because those components are in use without a tracked invocation. Tomasz's plugin bundles a theme, which explains its absence. The header also stays hidden when an organization sets `strictKnownMarketplaces`.